**Q: Do I have to take all six skills in the Fastly Agent Toolkit and then tell the agent which one to use each time? I'm only building a Compute app in Rust.**

Neither step is needed. Fastly's listing in the Claude plugin marketplace says to install individual skills based on your workflow. Its example matches your case: for developing Fastly Compute apps in Rust, add the falco and viceroy skills. Falco covers VCL linting, testing, simulation and formatting, while Viceroy covers local WASM-based Compute execution and testing for Rust projects. After installation, the skills activate automatically based on context, so you can simply describe the job, as in "Set up a local Viceroy dev server for this Compute app".